A single trace running from your code into the Claude API has three levels: your span on the outside, the SDK span within it, and the API span innermost. An observability platform can show them together when all of these spans are sent to it. In Python, make the call while your span is current, as with this beta Managed Agents event, where `client` and `session` already exist:

```python
from opentelemetry import trace

tracer = trace.get_tracer("my-service")

with tracer.start_as_current_span("summarize_issues"):
    client.beta.sessions.events.send(
        session.id,
        events=[{
            "type": "user.message",
            "content": [{"type": "text", "text": "Summarize the open issues"}],
        }],
    )
```

The setup this depends on is SDK tracing in the Anthropic SDK.